**Why a callback under a registered path doesn't match**

Registering `https://app.example.com/oauth` doesn't cover `https://app.example.com/oauth/callback`, because Claude Platform OAuth, currently a Beta Service, performs no prefix or wildcard matching. Each callback address needs its own registration, within a cap of 10 per app, and the `redirect_uri` value must be identical to a registered entry. Only the port of a local-development URI can vary: an entry such as `http://localhost:*/callback`, with an asterisk in the port position, accepts whichever port the `redirect_uri` names.